Claude Fable 5 removed the need for constant babysitting in Nate Schmidt's own engineering workflows and personal tests, by the Cursor engineer's account in Anthropic's July 2026 customer story. He stopped having to repeat his goals, remind the model of context, spell out the solution or audit the results. "I don't feel like I have to bootstrap Claude Fable 5 to understand the world I exist in and the problem I'm trying to solve," he said. "The model just has a sense of it out-of-the-box."